**My MCP connector came back Not approved from the Claude directory. That's final, isn't it? A colleague got Changes requested, which I guess is the only one you can recover from.**

You can resubmit from both. In the Claude directory developer portal (claude.ai/directory/manage), each of those MCP connector statuses puts the next step with you, and each starts with selecting **View feedback** to read what Anthropic wrote.

With **Not approved**, Anthropic's notes say why the listing wasn't approved. You can edit the listing and resubmit it.

With **Changes requested**, Anthropic left a note. Your colleague selects **View feedback** on the status card, addresses the note, and resubmits.